Integrating AI at each stage of software development, from defining requirements through to testing and deploying, is what characterizes the framework of OWT, a consulting firm and Swisscom company. When the telemedicine provider Medgate tested Claude Code across its development workflow, the solution was built on this OWT framework, as Anthropic's customer case study reports.